At an apparel retailer, four people edit the same product data, and the "color" field has drifted into a mix of spellings. Marcus, who owns data quality, needs to tighten the rules for that field and find out who changed what.

The Merchkit plugin for Claude handles both tasks. For taxonomy and schema, meaning the structure that defines a catalog's fields, it lets users inspect and edit attribute definitions, acceptable values, AI generation instructions and attribute classes. Marcus could review the definition of the color attribute in conversation with Claude and edit its acceptable values. For accountability, Merchkit's Claude marketplace listing says users can track and audit changes to the product catalog across team members, so he can look back at the edits his colleagues made.